A sports coach wants a remote training app that analyzes an athlete's posture from the camera feed and draws over it. The contractor he hired is using the Zoom Video SDK for Windows and has to decide whether the simple built-in rendering is enough.

The `video-sdk/windows` skill in the partner-built Zoom plugin (anthropics/knowledge-work-plugins) gives five cases that call for the Raw Data Pipe, the approach in which the application receives raw YUV420 frames and renders them itself. They are adding video filters or effects, recording to custom formats, computer vision processing, custom compositing, and streaming to non-standard outputs.

Posture analysis is computer vision, and drawing over the picture is an effect, so this project matches two of the five cases and the contractor should take raw frames. An app that only displays participants matches none, and the skill recommends the Canvas API, where the SDK renders directly to the window, for most use cases.